Moving a web-browsing agent from one cloud platform to another can leave its model unsupported even though the feature is offered in both places. Claude Opus 5.6, for example, is listed on Amazon Bedrock (bedrock-runtime) and Claude Platform on AWS but not on Microsoft Foundry (hosted on Azure). All three platforms mark the browser use tool, Claude's toolset for operating an application-run browser, as Available via the Messages API, and each one supports its own set of models.